One morning a paralegal named Tobiah opens Claude Desktop and gets a dialog titled **Extensions Disabled**. Two tools he installed have stopped: one he picked from the directory, and one a colleague sent him as a file. Each now reads **Disabled** and **Not allowed in your current organization.**

His firm has turned on the desktop extension allowlist, a Team and Enterprise plan control that limits which desktop extensions (local MCP servers packaged as `.mcpb` files) members can install. While it is on, Claude Desktop switches off two kinds of installed extension. The first kind came from the directory but isn't on the organization's list. The second kind is any extension installed from an `.mcpb` file.

Tobiah's directory tool falls in the first group and the file from his colleague in the second. To use either again, he needs his organization to add it to the list.